**The private-repository check on public code hosts**

The private-repository check in Claude Desktop on 3P applies to plugin marketplaces on public code hosts such as `github.com`. At every fetch of a repository that has a credential but no pin (no full commit SHA in `ref`), Claude Desktop confirms that the repository is private before installing plugins automatically. The Anthropic marketplaces that need no pin are excused from it. Other hosts, such as your own GitLab or GitHub Enterprise server, get no check, so plugins there install and update even when the repository is readable by anyone.